**`client.messages.stream` and the stop reason (Anthropic Python SDK)**

`client.messages.stream(...)` opens a streamed Claude Messages API request as a context manager whose events can be iterated. The stop reason, which says why Claude quit generating, is found on events whose `type` is `"message_delta"`, under `event.delta.stop_reason`. The value is tested before use so that an unset one is skipped.

```python
client = anthropic.Anthropic()

with client.messages.stream(
    model="claude-opus-5-6",
    max_tokens=1024,
    messages=[{"role": "user", "content": "Name three rivers."}],
) as stream:
    for event in stream:
        if event.type == "message_delta":
            stop_reason = event.delta.stop_reason
            if stop_reason:
                print(f"Stream ended with: {stop_reason}")
```